A regional weather service backfills decades of station readings with an agent. One afternoon the agent's turn halts, the developer closes the browser tab, and the backfill is still churning the next morning.

This session runs on Claude Managed Agents (beta) with async tools, where the agent starts scripts that do their work through tool calls. After most stops, those scripts stay open and continue with no time limit. The thread remains `running` while they work, so runtime accrues.

The way to end them is to interrupt the agent. The server then ends the scripts and closes their open calls, writing an error result for each. That includes calls that wait on you, such as one that needs a confirmation, so the service should drop those from its pending list. The budget is the stop that differs: there, the server ends some scripts itself.